**Design note: one bucket for EFS on Claude Platform on AWS**

*Context.* A team is enabling Enterprise Frontier Safeguards (EFS, beta) on a new workspace on Claude Platform on AWS, where the bucket provider is Amazon S3.

*Required roles.* EFS defines two bucket roles. The Safety data bucket holds Sealed Safety Data, the encrypted prompts, responses and model reasoning, in the team's own cloud account. This arrangement is called customer-owned storage, and EFS always needs it. The Case bucket receives the workspace's Transcripts and Safety Cases in a form that staff can read. It is mandatory on Claude Platform on AWS, as it is on Claude Models on Google Cloud (Anthropic managed).

*Decision.* A single bucket fills both roles. One bucket is allowed to be the Safety data bucket and the Case bucket at once, and that is the layout to plan for. A different bucket might not receive Transcripts and Safety Cases, even when the save succeeds.

*Console configuration.*

1. On the Data retention page in the Claude Console, connect the bucket under **Storage destinations**. A bucket connected there is a storage destination.
2. For the workspace, select that destination under **Sealed Safety Data storage**.
3. Select the same destination under **Safety Case and Transcript storage**.

*Verification.* A new workspace typically starts using customer-owned storage within 10 minutes, and the same applies to an existing workspace that had no bucket. Longer waits are possible, so the signal to track is the arrival of the first new object. The team then waits 10 further minutes and schedules its checks and production move around that point.